When the messages cache stops matching from the position of a thinking block, yet tools and system prompt still hit, one cause on the Claude API is that the block was dropped on that request. This happens, for example, if the receiving model can't read the block, or if the history-editing check results in `drop_block`. Unlike tool, system prompt or effort changes, a drop has no escape hatch. The cache survives when readable thinking blocks are returned exactly as received.